**Settings levels behind a Claude Tag Slack channel**

The Anthropic Terraform provider, installed from `anthropics/anthropic` and offered as a public beta, includes a data source named `anthropic_beta_claude_tag_slack_channel`. It reads a Slack channel set up for Claude Tag. Its `settings` attribute holds what the channel stores or, when `include_inherited` is `true`, what applies in the channel once the levels above it are taken into account. A companion read-only attribute, `sources`, records for each setting the settings level that its value comes from.

The `guest_policy` setting governs what Claude does in a channel while a Slack guest is in it. Its origin is reported in `sources.guest_policy`, a read-only block with six nested attributes, one for each kind of level: `default`, `slack_channel`, `slack_default`, `slack_grid_channel`, `slack_parent_channel` and `slack_workspace`.

Instructions are reported differently, because several levels can contribute text to them. `sources.instructions` is therefore a list. It holds every settings level that adds text to `instructions`, with the broadest level first, in the order in which the text is joined. When no level contributes, the list is empty. Each entry has the same six read-only nested attributes that `sources.guest_policy` has.

The six attributes are not equally detailed. Under both `sources.guest_policy` and `sources.instructions`, the `default` and `slack_default` levels list no attributes of their own. The other four, `slack_channel`, `slack_parent_channel`, `slack_workspace` and `slack_grid_channel`, carry identifiers. Because the provider is beta pre-release software, breaking changes may require updates to a configuration.